A translation agency's C# service starts an agent run as soon as a document arrives. The developer's plan is to let the run begin, wait for an account manager to pick a spending limit, and attach the limit afterwards.

That order won't work in Claude Managed Agents (beta). A budget can't be added to a session after the session is created, so the limit must be known before the create call. She reorders the flow: the manager chooses the amount first, and the service then starts the session with the budget included. In the Anthropic C# SDK:

```csharp
using Anthropic.Models.Beta.Sessions;

var session = await client.Beta.Sessions.Create(new()
{
    Agent = agent.ID,
    EnvironmentID = environment.ID,
    Budget = new() { MaxListCost = new() { Amount = "500", Currency = "USD" } },
});
```

The amount is a string in cents, which makes "500" a budget of $5.